Beatriz is joining a data team's rotation and wishes the past quarter's outages were written down in one place instead of scattered across threads. When a team sets up Anthropic's oncall-kit, Phase 1 (Mine) of the `oncall-setup` skill produces such a file. Claude seeds `lessons.md` from `templates/lessons.md`, writing one entry per distinct resolved incident from the history the team agreed to mine. Entries use the formats the template defines (incident, investigation or GOTCHA) and are ordered newest first. Claude also writes the file's opening Status banner. The triage reference files drafted in the same phase include known-cause pointers into `lessons.md`, so Beatriz can start from a playbook and follow it to the earlier incident, or read from the top for the most recent ones.